With a board call starting shortly, a solo general counsel at a startup has only a couple of minutes to get a new tool working. The corporate-legal plugin from Anthropic's claude-for-legal repository offers a quick setup for this case through `/corporate-legal:cold-start-interview`, the interview that writes the plugin's configuration. According to the skill's opening preamble, the 2-minute path captures his role, practice setting, jurisdiction and module selection, where the modules are M&A, board, public and entity management. It also supplies working defaults for four things he has not specified: materiality thresholds, issues-memo format, board-minutes format and disclosure-schedule format. He gets there by picking "quick" when the preamble asks "Quick or full?" The defaults are generic rather than his own, and the longer 15-minute setup is what replaces them with his real figures and house formats.